**The records behind the Operations and Quality Register dashboards**

Two dashboards in Claude for Manufacturing are fed by defined record shapes. The Quality Register dashboard is rebuilt whenever a run writes a row, and its rows come from `ncr-writeup` and `root-cause-capa` in chains 2 and 5 under the contract `quality-register-record.md`. The trend on the Operations dashboard comes from what `morning-plant-pulse` emits in chain 3, which the next pulse run reads, and the contract for it is `pulse-day-record.md`.